**Can settings pushed to developers reach Anthropic?**

Permission rules, auto mode settings and the instructions written in the `claudeMd` key are among the settings Claude Code passes along to the model. Wherever prompts reach Anthropic, such settings can arrive there as well. This applies to the managed settings distributed by Claude apps gateway, which originate in the operator's gateway YAML and are delivered to the Claude Code CLI. Check the gateway's configured upstreams to find out whether prompts, and with them these settings, go to Anthropic.